**Recognizing RBAC group and role IDs**

A string like `rbac_group_012rppKaSVsmTo6NqRDXQXNF` identifies an RBAC Group, and a string like `rbac_role_016J8xVtKpDq3Wy9ZmN2hR4s` identifies an RBAC Role attached to a group. The first is the sample value of the `id` field and the second is the sample entry of the `role_ids` array. Both come from the example 200 response of the Claude API's Create RBAC Group endpoint, part of the RBAC Groups API offered only to Claude Enterprise organizations.